More than $1 back for every dollar spent on tokens is the condition under which minimizing costs is the wrong goal, provided the company knows it is getting that return. The same argument expects intelligence at the level of the Fable model to get cheaper with time, as intelligence has over the last few years, and prefers that everyone at Ramp become good at pushing the frontier on hard problems sooner than later. Ramp CTO Rahul Sengottuvelu made this case to Boris Cherny in Anthropic's Office Hours series.